**Which monitor field does what in Claude Code**

The text that a Claude Code user sees for a plugin monitor in the task panel and notification summaries comes from the entry's `description`. The long-lived shell process behind it, started in the session working directory, comes from `command`. What tells the monitor apart from others in the same plugin is `name`. All three are mandatory in this strict object, and only `when` may be omitted. User-configured values can't be substituted into `command` with `${user_config.*}`: a shell would re-parse them, so the monitor fails with an error instead of running.